**I assumed Claude Managed Agents keeps nothing once a session goes quiet, so it falls under zero data retention. Correct?**

That assumption is wrong on both counts. Claude Managed Agents, which is in beta, is not eligible for zero data retention (ZDR). There is one exception: self-hosted Managed Agents under Legacy ZDR. Both parts of that exception matter, since it names self-hosted deployments and Legacy ZDR together.

As for what is kept, sessions are stateful resources. A session's transcript persists until you delete it, so a session going quiet doesn't remove it. When you want a transcript gone, you have to delete it yourself.